**What an `spl_...` ID and a null amount refer to**

An ID beginning with `spl_` in the Claude API identifies a cap on metered spend that covers a single scope over a single period, counted in minor units of the organization's billing currency. Seeing `null` as its `amount` tells you only that this scope has no numeric cap configured. A limit may still apply, and the effective report (`GET /spend_limits/effective`) is where to check. Objects of this kind have the type `spend_limit`.